A game studio's art director has a half-finished style kit for a prototype on claude.ai/design. The studio has Organization-wide sharing on, and she doesn't want rough work cluttering every colleague's design system menu once things move to Claude.

She should turn off "Published" for that design system in standalone Claude Design before it moves. With Organization-wide sharing on, most published design systems that aren't private are shared with everyone in the organization during the move. With "Published" off, hers arrives shared only with its owner and the people added to it by name.

Timing matters, because turning off "Published" after the move doesn't change anything in Claude. She should also leave the studio's default design system alone: the organization's default design system should stay published.